Working inside Cowork, a lab manager sees Claude say that it will check his plugin by hand. He wants to know what such a check includes.

When `claude plugin validate` is unavailable, the create-cowork-plugin skill in Anthropic's knowledge-work-plugins repository gives Claude a manual list. The manifest `.claude-plugin/plugin.json` must exist and contain valid JSON with at least a `name` field. That name must be kebab-case: only lowercase letters, numbers and hyphens. Component directories that the plugin references (`commands/`, `skills/`, `agents/`, `hooks/`) must exist and hold files in the expected formats, which are `.md` for commands, skills and agents and `.json` for hooks. Every skill subdirectory must contain a `SKILL.md`. Claude reports what passed and what failed, and fixes errors before packaging.